**Questions and answers: Claude's Investment Banking plugin and its Merger Model use**

*What is Investment Banking in the Claude marketplace?*
It is a plugin that supplies productivity tools for investment banking. The listing is at claude.com/marketplace/plugins/investment-banking and carries an "Add to Claude" link.

*Which areas of work do its tools address?*
According to the listing there are four. They are client and market insights, deck creation, financial analysis, and transaction management.

*What does a user produce with it?*
The plugin is for building merger models, pitch decks, strip profiles, and deal materials within investment banking workflows.

*Which example use deals with merger models?*
That is the use named Merger Model. It runs accretion/dilution analysis on acquisitions.

*What does a Merger Model request look like?*
The listing offers this prompt: "Run an accretion/dilution analysis for a $5B all-stock acquisition".

*What details does that prompt supply?*
It gives three. The type of analysis is accretion/dilution, the size of the acquisition is $5B, and the deal is all-stock. Neither the acquirer nor the company being acquired is named in the example.

*Is merger modeling the plugin's whole purpose?*
No. Merger models are one of four outputs in the plugin's description, and financial analysis is one of the four areas that its tools cover.